### Sorting stream events by kind, then by permission

Each event from a Claude Managed Agents session raises up to two questions for a Python client that runs custom tools. Is this a request to run one of my tools? If so, may it run now, or does it need approval? Only two answers to the second question call for client code, because a denied call gets its reply from the server. That shape maps onto a `match` on `event.type` containing a second `match` on `event.evaluated_permission`.

```python
for event in stream:
    match event.type:
        case "agent.custom_tool_use":
            match event.evaluated_permission:
                case "allow":
                    ...
                case "ask":
                    ...
            # denied calls fall through: nothing to send
```